Getting a private, editable copy of a coworker's dashboard or calculator in Claude is done by choosing Make your own, after which the copy can be modified with Claude's help. Someone who needs no changes can simply use the shared artifact in its existing form. Both choices are offered for the coworker-shared artifacts found on Explore, the Claude page that Anthropic announced in beta on December 9, 2026.